# Code review: a shell script that installs a Claude Code plugin

The script under review installs a Claude Code plugin from the shell, without starting a session:

```shell
claude plugin install formatter
```

**Comment 1: name the marketplace.** A marketplace is the catalog Claude Code installs plugins from, and each machine keeps its own copy. Given a bare name, `claude plugin install` searches the catalogs it already holds and doesn't refresh them. A teammate with an older copy could see `Plugin "formatter" not found in any configured marketplace`. The in-session command words it differently: `/plugin install formatter` gives `Plugin "formatter" not found in any marketplace`, and it refreshes only marketplaces with auto-update on. Adding the marketplace name makes Claude Code refresh that marketplace ahead of the lookup. With a marketplace called `acme-tools`:

```shell
claude plugin install formatter@acme-tools
```

**Comment 2: no "already installed" guard is needed.** When the plugin is present at the target scope, the command prints `Plugin "formatter@acme-tools" is already installed (scope: user)` and exits 0, so a second run doesn't fail. A guard that skipped the command would also skip a repair: if the plugin's cache directory is missing, this same command re-downloads it.

**Comment 3: match the right success text.** If the script adds an explicit refresh and checks its output, use the terminal wording:

```shell
claude plugin marketplace update acme-tools
```

This prints `Updated marketplace: <name>` on success. The line `✔ Updated 1 marketplace` belongs to `/plugin marketplace update` inside a session.